For working with attachments in QuickBooks from Claude, three tools are named: `attachments_upload`, `attachments_search` and `attachments_delete`. For working with accounts, there are five: `accounts_create`, `accounts_get`, `accounts_search`, `accounts_update` and `accounts_balances`. Both groups belong to the Intuit QuickBooks Plugin, which brings QuickBooks Online bookkeeping and accounting work into Claude.